Granting one extra tool to a single Claude Managed Agents session means sending the agent's existing tools together with the new one. Any tool left off the list is absent from that session, because the supplied list takes the place of the agent's list and isn't combined with it. This full-replacement behavior holds for `tools` and for every other field given a value in an `agent_with_overrides` object at session creation.